**Conflicting personal and project rules in Claude Code**

When a personal preference says one thing and a project's rule says another, there is no guaranteed winner, and Claude may act on either instruction. Appearing later in context doesn't give the project's version precedence, because neither group of rules overrides the other. The fix is to remove the contradiction. The two groups involved are user-level rules in `~/.claude/rules/`, which Claude Code loads first, and project rules in `.claude/rules/`, which it loads after them.